**Getting a file into a `tool_result` when Claude never asked for it**

*I want an untrusted `AGENTS.md` delivered as a tool result. Must I wait for a tool call?*

The Claude API gives you two routes. Tell Claude to read the file with a tool, leaving its text out of your message. Or, after the next user message, append the call yourself, for a file-reading tool you have declared (`read_file` is an example name):

```json
[
  {"role": "assistant", "content": [{"type": "tool_use", "id": "<new id>", "name": "read_file", "input": {"path": "AGENTS.md"}}]},
  {"role": "user", "content": [{"type": "tool_result", "tool_use_id": "<new id>", "content": "<file text>"}]}
]
```

The `user` message comes directly after, and `tool_use_id` matches `id`. Leave both messages in place. Each new version of the file gets a new pair with a new `id`.